Museum staff use an app in which Claude writes audio-guide scripts into a storage tool, and its code resends the same request whenever a response ends without a finished script. Some of those retries never succeed.

The tool streams with `eager_input_streaming: true`, so the Claude API does not buffer its input, and a response that stops early can leave a `tool_use` block cut off. Tools run only when `stop_reason` is `tool_use`. Every other stop reason has its own handling:

| `stop_reason` | Action |
|---|---|
| `max_tokens` | Retry with a higher `max_tokens`. |
| `model_context_window_exceeded` | Shorten the conversation. |
| `refusal` | Stop. |
| `schema_enforcement_failed` | Stop. |
| `pause_turn` | Continue the turn without running any tools. |

In none of these five cases does the storage tool run, even when the partial script parses cleanly, because truncated input usually parses as a valid partial object.